**One key or two in the thinking object**

A request from the Claude Cookbook's latency optimization notebook carries a thinking object with either one key or two. When the type is `"disabled"` or `"between_tools"`, `type` stands alone. Adaptive thinking, the notebook's baseline on Claude Opus 5.5, gets a second entry whose value is `"omitted"`, so the argument given to the Anthropic Python SDK reads:

```python
thinking={"type": "adaptive", "display": "omitted"}
```

That second key is `display`, and the notebook attaches it to adaptive requests on the Claude API and to no other type.